**What's `toolset_name` on a tool result for, and what can the value look like?**

It identifies a tool family. In the Claude Messages API, some tools are members of a toolset, such as the browser toolset. When a `tool_result` block answers a call to a toolset member, its optional `toolset_name` gives the toolset family of the paired `tool_use` block. That `tool_use` block has its own optional `toolset_name` naming the family the member belongs to. The value is a string or null. A string must be 1 to 64 characters long and match `^[a-zA-Z0-9_-]+$`, which permits letters, digits, underscores and hyphens but not spaces or dots.